Gate 2 of the `inspection-to-capa` skill in Claude for Manufacturing comes after step 7, the production of the customer-facing pack. Nothing customer-facing leaves until the redaction diff has been reviewed; the redaction is a reviewable diff and never a silent filter. The internal 8D report holds cost data, other customers' names, supplier identity and internal process detail, none of which may appear in the customer version. A recurrence, however, stays in, because in the skill's words removing it "is misrepresentation, not redaction."